**Which environment variable translates model names for a gateway on self-hosted Claude Managed Agents? Our gateway uses its own IDs and I can't find one.**

There isn't one. The translation lives in `inference.gateway.model_map`, which you can set only in the server's YAML settings file. On Docker Compose that file is `compose.config.yaml`, and on Kubernetes it is the `server.config` value of the server Helm chart.

Each key is a model ID that agents can name, and each value is the ID that your model gateway expects. Quote every value. Replace both placeholders below with your own IDs:

```yaml
inference:
  provider: gateway
  gateway:
    model_map:
      agent-model-id: "gateway-model-id"
```

The map is required with `inference.provider: gateway` and has no default.